**Q: My Claude Code mod sets both colors and a message style for the Desktop app's Code tab. Teammates on older versions get neither. How do I handle that?**

Passing the style with colors or a backdrop in one call from one mod is right, since each `$.theme.set` call replaces the whole theme. The catch is that Claude Code versions before v2.1.329 reject a call that includes `style` or `sound`. To keep colors and backdrop on those versions, catch the error, log it, and repeat the call without `style` and `sound`:

```javascript
try {
  await $.theme.set({ colors: theme, style })
} catch (error) {
  $.ui.log(error.message)
  await $.theme.set({ colors: theme })
}
```

Here `theme` comes from `makeColors`, which builds a theme from hex colors, and `style` is your message style object. Colors themselves need v2.1.324 or later.